A backend engineer at a telehealth startup is sorting out three Zoom calls that deal with a person's credentials: two that retrieve a value and one that cancels a single sign-on token. He assumes all three offer the same set of permission endings.

They differ in one place. The granular OAuth scopes reference in the partner-built Zoom plugin (anthropics/knowledge-work-plugins) lists these scopes, the OAuth permission strings per endpoint:

```
Get the user's ZAK          user:read:zak       user:read:zak:admin
Get a user's token          user:read:token     user:read:token:admin     user:read:token:master
Revoke a user's SSO token   user:delete:token   user:delete:token:admin   user:delete:token:master
```

"Get the user's ZAK" has an unsuffixed and an `:admin` scope, with no `:master` variant listed. The two token endpoints come in all three variants. Revoking the SSO token uses the verb `delete`, and the ZAK has its own resource name, `zak`, apart from `token`.